**The code execution container has no internet**

The code execution container in the Claude API has internet access completely disabled for security, and no outbound network requests are allowed from it. One consequence concerns dependencies: Claude can't download or install additional packages at runtime. Code running there is limited to the pre-installed libraries, such as pandas, numpy and matplotlib.